# Design note: offering Claude Code's Code Mode across accounts and cloud providers

This note is for a platform team deciding which developers can try Code Mode, the experimental Claude Code feature in which Claude writes JavaScript that makes tool calls. It is off by default.

**Supported routes.** Developers can use a Claude subscription, a Console account, or a cloud provider such as Amazon Bedrock, Google Cloud's Agent Platform, or Microsoft Foundry. Any cloud provider requires Claude Code v2.1.331 or later.

**Excluded routes.** Code Mode is not usable through a gateway or with Claude for Government. The organization also must not use the HIPAA configuration.

**Enterprise Admin Console sign-in.** Reaching a cloud provider through this sign-in narrows the choices to two: Agent Platform, or Amazon Bedrock without the Mantle endpoint.

**Direct connections.** Certain settings keep Code Mode from starting even on a supported account. An API key helper on a direct connection to Anthropic is one of them.

**Model names.** The model must be Claude Opus 5.5, Sonnet 5.5, Haiku 5.5, Fable 5.2, or a later one. When developers select a model by a deployment name or an application inference profile, that name has to point to one of these models. The person who manages the name is the one to ask.

**Switching routes later.** Any Code Mode session can be resumed only with Code Mode on. A session that has run with a Claude subscription or a Console account can't be resumed afterward on a cloud provider such as Amazon Bedrock. A team planning a move from Console accounts to Bedrock should expect to start new Code Mode sessions there.